**Q: "Compliance" sounds heavy. What do I actually do on that step when submitting my plugin to Anthropic's directory?**

There are two tasks on the **Compliance** step in the developer portal at claude.ai/directory/manage. First, check the contact email and make sure it's an address where Anthropic can reach you about the submission. Second, select the acknowledgements. There are four, and you need to select all four.

The step sits between **Data handling** and **Review and submit**. After completing it, you confirm the details, choose how new versions reach the directory, and select **Submit for review**.